# Laying Out a Spreadsheet for Claude API Cost per Task

Past traffic is the first place to look for a cost baseline, because using it costs nothing. A spreadsheet can handle both forms of history.

## Sheet A: from usage and cost reports

Two cells are enough: total dollars and number of tasks. The reports fill the first cell only. Obtain the second from the developer or the application's own logs, then divide.

## Sheet B: from logged `usage` objects

Give each logged request a row, and include a task ID column from your application. Split the tokens by billing type, with I as the model's base input rate:

| Column | Rate |
|---|---|
| Regular input | I |
| Cache writes, 5-minute duration | 1.25 × I |
| Cache writes, 1-hour duration | 2 × I |
| Cache reads | a fraction of I that differs by model |
| Output | the output rate |

These are four token counts, with cache writes shown in two columns because the multiplier depends on duration. Keep the rates in a separate lookup table with one row per model, since no single cache-read figure holds for all models. Fill that table from the pricing page at the time you fetch rates rather than typing in remembered values.

Next, group the rows by task ID and sum the cost in each group. This is the step that turns request costs into a baseline: the rollup is per task, never per request. An agent loop that made nine requests to finish one job contributes one task whose cost is the sum of nine rows.